A client that gets HTTP 400 from the Claude API's Get Skill Version endpoint may need to know whether the cause is `organization_on_hold` or `claude_code_key_creator_not_member`. Since both codes share status 400, the distinguishing value has to be read from the response body. For `GET /v1/skills/{skill_id}/versions/{version}`, the field that carries it is `error.details.error_code`.